Suppose you read a memory, a text file in a Claude Managed Agents memory store (public beta), decide to remove it, and want the removal to depend on the text still being what you saw. An agent or another writer could have changed the file in between. Tie the deletion to the content hash from your read by passing it to `memories.delete` as `expected_content_sha256`. This Python SDK example reads first and then deletes conditionally:

```python
mem = client.beta.memory_stores.memories.retrieve(memory_id, memory_store_id=store.id)
client.beta.memory_stores.memories.delete(
    mem.id,
    memory_store_id=store.id,
    expected_content_sha256=mem.content_sha256,
)
```